Reference material, media and loop are the three checks for bulky content in a code-based cost profile of a Claude API application. Reference material covers documentation or a manual inlined into every request. Media covers images, PDFs or large files that enter the context at full size. Loop covers how many turns deep an agent goes and whether bulky tool results accumulate across those turns.